**Pulling per-user token counts from the command line**

To see each user's token usage from a given start time onward, a Claude Enterprise organization needs a URL, an API key with the `read:analytics` scope, and a `starting_at` value. The command below also sends the optional `anthropic-version` header.

```bash
curl -G https://api.anthropic.com/v1/organizations/analytics/user_usage_report \
    -H 'anthropic-version: 2026-10-21' \
    -H "Authorization: Bearer $ANTHROPIC_API_KEY" \
    -d 'starting_at=2026-09-01T00:00:00Z'
```

This command targets Get Per-User Token Usage, a legacy Claude API report. When building something new, use `GET /v1/organizations/analytics/usage` in the Usage and Cost Analytics API.